**Seven kinds of Zoom problem**

Automation, embedded meetings, custom video, in-client app behavior, event delivery, AI tooling, and support/phone/contact-center work are the categories into which Claude is told to sort a Zoom request before a surface such as the REST API or Meeting SDK is recommended. Sorting is the second step; the first is to identify what the user's actual goal is. These instructions open the workflow of `plan-zoom-product`, a skill in the partner-built Zoom plugin in anthropics/knowledge-work-plugins.